A PDF that asks for a password when opened, or one that is encrypted, is outside what Claude accepts as a document. Apart from that exclusion, Claude works with any standard PDF, subject to the request size and page limits. This rule is the format requirement of PDF support on Claude Platform, stated as standard PDF with no passwords or encryption.